**Upgrade planning: Claude Mythos 5.2 won't take forced tool use, and we rely on it in three places for different reasons. What's the replacement playbook?**

Start by leaving `tool_choice` at `auto` in your Claude Messages API requests. Every model accepts it, including Claude Mythos 5.2, which returns a 400 error for `any` and `tool`. It also lets Claude think or explain before making a call.

Then ask what each forced call was really for:

- **Getting one particular tool called:** request that tool in a `user` message. Claude Mythos 5.2 might still answer without it, so check the response for a `tool_use` block.
- **Getting inputs that match your schema:** use strict tool use (`strict: true` on the tool definition).
- **Getting a response in a fixed JSON shape:** use structured outputs.